A cleanup tool at a university's IT department removes Claude Tag resources left over from finished courses. Its retry logic resends failed calls, and the log now lists "not found" errors for items that clearly existed a moment earlier.

In the Claude Tag API, a beta available to Claude Enterprise organizations for managing Claude Tag in Slack, a repeated `DELETE` returns `404` because the first request already removed the resource. Repeating it is safe, and the tool can count that `404` on a retry as a finished deletion.

Credentials need more care. A credential's ID, which starts with `apc_`, also returns `404` after a person replaces the credential's secret in claude.ai. For a stored credential ID, a `404` therefore has more than one possible cause, so the tool should look at the Claude Tag Bundle's current credentials before reporting the removal as done.